**Timeline of a by-hand setup for Slack × Claude Managed Agents**

This sequence follows the manual path of the `managed-agents/slack` quickstart in anthropics/claude-quickstarts, which links Slack to a Claude Managed Agent, an agent run by Anthropic.

**Before starting.** The machine needs Bun, a public HTTPS tunnel such as ngrok, and version 2.0 or later of the `ant` CLI (`brew install anthropics/tap/ant`). The code requires `@anthropic-ai/sdk` ≥ 1.0.0.

**First, authenticate.** Run `ant auth login`, which is needed once. The alternative is an API key from platform.claude.com, exported as `ANTHROPIC_API_KEY`.

**Second, create the resources.** Run `ant apply agents environments`. It takes the environment from `environments/slack-assistant.yaml` and the agent from `agents/slack-assistant.md`. In the agent file, the configuration sits in the frontmatter and the system prompt is the prose.

**Third, configure.** Run `cp .env.example .env`, then follow the local dev checklist in `skill.md` for the Slack and webhook halves.

**Fourth, start the server.** Run `bun run dev`. The Bun server and its routes are defined in `src/main.ts`.

**Only with the server up, save the Request URL in Slack.** Slack verifies that URL at the moment of saving, so the server must already be running. In the code, `src/slack-events.ts` handles `url_verification` and checks the Slack signature.

**From then on,** `src/slack-events.ts` gives a mention its fire-and-forget kickoff, and `src/agent.ts` calls `sessions.create` and sends a `user.message` with routing metadata.